**Recurring requests to Claude through an MCP server**

Retyping the same request every week invites omissions. A team that always asks Claude, "Book a room for our team meeting next Monday at 10 a.m.," can have that text stored on its MCP server, where each member selects it from a menu and every detail is included. Claude then does the work by calling the server's tools, `find_available_rooms` to check availability and `book_room` to make the booking. The stored, frequently sent message is what MCP calls a prompt.